**`defer_loading` plus `tool_addition`: a two-step pattern**

`defer_loading` hides a declared tool at the start of a conversation, and a later `tool_addition` reveals it. Both steps come from mid-conversation tool changes, a Claude API beta that requires the header `inline-tools-2026-09-15` or `mid-conversation-tool-changes-2026-07-01` and does not run on Claude Sonnet 5. Step one is an entry in `tools[]`; step two is a system message appended to `messages[]`. The Python version:

```python
# Step 1: entry in tools[]
{"name": "get_forecast", "description": "Get 5-day forecast",
 "input_schema": {"type": "object", "properties": {"city": {"type": "string"}}},
 "defer_loading": True}

# Step 2: appended to messages[] later
{"role": "system", "content": [
    {"type": "tool_addition", "tool": {"type": "tool_reference", "name": "get_forecast"}},
]}
```